Working in a language other than Python does not rule out learning from the examples in anthropics/claude-cookbooks. Any programming language able to interact with the Claude API can be used to apply the same concepts, even though most of the sample code is Python. Whatever the language, getting the most from the examples calls for a Claude API key, which the Claude Cookbooks README lists under its prerequisites.